**Writing a help-desk note: what exact steps unblock Claude Tag in Slack after our security server denies a message?**

Two steps, and the order is fixed. This applies when Claude Enterprise Inference hooks, which let your AI security server allow or deny requests, have blocked a message.

1. In Slack, edit the denied message. If it is a reply, deleting it is the alternative.
2. Send the restart command on its own where Claude was answering, either in that thread or at the channel's top level:

```
@Claude !restart
```

The new session rereads the messages still in Slack. Restarting before the edit or deletion would bring the denied content back in.